**Persistent, encrypted secrets for the MCP Inspector in Docker**

Having secrets survive restarts without sitting in plaintext takes three additions to a basic MCP Inspector container: a volume on `/home/node/.mcp-inspector`, a read-only mount of a previously generated key file, and a variable giving that key's path inside the container. The same key is needed each time. All three appear in this `docker run` invocation of `ghcr.io/modelcontextprotocol/inspector`:

```bash
docker run --rm -p 127.0.0.1:6274:6274 \
  -v mcp-inspector-data:/home/node/.mcp-inspector \
  -v "$HOME/.config/mcp-inspector/secret-key:/run/secrets/mcp_inspector_secret_key:ro" \
  -e MCP_INSPECTOR_SECRET_KEY_FILE=/run/secrets/mcp_inspector_secret_key \
  ghcr.io/modelcontextprotocol/inspector
```